**`context` holds metadata, `source` holds citable text in Claude document blocks**

`context` is an optional document block field in the Claude API that the model reads but never cites, and `title` is treated the same way. Only text inside `source` is citable. Because `title` is limited in length, `context` is the place for metadata, as text or stringified JSON:

```json
{
  "type": "document",
  "source": {"type": "text", "media_type": "text/plain", "data": "Returns are accepted within 30 days."},
  "title": "Returns policy",
  "context": "{\"author\": \"Support team\", \"version\": 3}",
  "citations": {"enabled": true}
}
```